**Adding a line break versus dispatching in Claude Code's agent view**

Someone typing a multi-line message in the agent view's dispatch input could add a line break the same way as in the regular prompt after Claude Code 2.1.248 (August 27, 2026): with shift+enter. To dispatch and attach in one keystroke, that release assigned a different combination, ctrl+enter.